After an eval of a Claude app runs, the user may want to see how a particular case scored or which prompt was used. In the `/claude-api build-eval` workflow of the `claude-api` skill, the chat generally stays short, with a one-line headline and a file path. The case-by-case detail, including prompts and per-case scores, is in the file at that path, named `report.html`.